**Requesting a refund once a Claude for Android subscription is inactive**

If a subscription you bought on Claude for Android is no longer active and you want a refund, the Claude Support team needs information from you to review the charge and decide eligibility. You can supply the email address linked to your Google Play account. Alternatively, look on the Google Play receipt for a code shaped like `GPA.xxxx-xxxx-xxxx-xxxxx` and send that; it is called the GPA order number.